Anthropic's Stairwell case study lists three things that the cybersecurity company does with Claude. Stairwell processes security data of 40,000+ characters. It analyzes complex security data with minimal prompt engineering, meaning little work on crafting instructions for the model. It also converts technical security findings into clear, actionable insights for teams of all experience levels.